A platform engineer assembling a binder-design stack wants to know which tools have a ready-made accelerated build and which she must fetch elsewhere.

Anthropic's Binder Gauntlet guide names the relevant kits in the `uplifting-biomolecular-modeling` release. The generators are RFdiffusion, RFdiffusion3, BindCraft (the `colabdesign` kit), PXDesign, BoltzGen, Proteina-Complexa, Genie 3, mosaic and the ESM cookbook's gradient-guided binder design through ESMFold2. Sequence design is covered by ProteinMPNN, with its soluble weights. The structure predictors are ColabFold, Boltz-2, Chai-1, Protenix, OpenFold3 and ESMFold2, including ESMFold2's fast, alignment-conditioned and no-alignment variants. AF2 initial guess handles interface scoring.

RFD4-Proteina has no kit in the release. She installs it from its own repository, `github.com/RosettaCommons/RFD4-Proteina`, and reads its model card at `huggingface.co/nvidia/RFD4-Proteina`.